**Two scripts at once, and the login is gone**

Ben launched two test scripts in parallel, both calling the MCP Inspector CLI with `--use-stored-auth` to reuse his web Inspector login. One failed to authenticate. His provider issues rotating refresh tokens, which work only once.

The Inspector's stored auth entry records no expiry, so `--use-stored-auth` exercises a stored refresh token on every run. With rotating refresh tokens, this opens two narrow failure windows. Two concurrent invocations against the same state file can race for the token, which fits Ben's case. Separately, a crash between a successful refresh and the write-back leaves the rotated token unsaved.

Both failures are unlikely. The recovery is the same for each: Ben re-authorizes in the web client, and later runs use the newly stored auth.